The quote-build skill in Anthropic's Claude for Manufacturing plugin treats a confirmed rate as the plant's own number, as much as one set in an `MFG_*` environment variable. A rate is confirmed when the rates file records it as given by a named person on a date and approved at onboarding. It prices the job with no placeholder label. The internal cost sheet cites it as "plant profile, confirmed by <name> on <date>", and it is left off both the assumptions list and the gaps list.